A shortcut that should bring up the list of Claude Code sessions on an iPhone or an Android phone, without picking one session or starting a new one, needs a link to the Code tab of the Claude mobile app. That tab opens on the session list, as long as the account has access to Claude Code. The link to put in the shortcut, or in a web page or another app, is `claude://code`.